**Worked example: checking budget exceptions with Programmatic Tool Calling**

A team expense agent on the Claude API has found three engineers whose travel spending passed the standard $5,000 quarterly limit: ENG001, ENG003 and ENG007. Some employees have a custom travel budget, so each of the three needs a lookup before the agent can say who is really over. The Claude Cookbook example of November 24, 2025 solves this with Programmatic Tool Calling (PTC), the feature in which Claude writes code that calls tools inside the code execution environment.

The lookup tool, `get_custom_budget`, accepts a single input, `user_id`. In the script written by `claude-sonnet-4-6`, the tool is an async Python function that receives its inputs as a dict. These excerpts come from the script's `async def main()`:

```python
exceeded_ids = ['ENG001', 'ENG003', 'ENG007']

budget_tasks = [
    get_custom_budget({'user_id': emp_id})
    for emp_id in exceeded_ids
]

budget_results = await asyncio.gather(*budget_tasks)

for i, emp_id in enumerate(exceeded_ids):
    budget_info = json.loads(budget_results[i])
    actual_budget = budget_info['travel_budget']
    travel_total = exceeded_amounts[emp_id]['travel_total']
```

The list comprehension creates one task per employee, and `asyncio.gather` runs them in parallel. Every result goes through `json.loads`, after which the script reads the `travel_budget` field. The dict `exceeded_amounts`, defined earlier in the script, holds each person's name and travel total, such as 9177.88 for ENG001. Total and budget are then compared in the code execution environment.

On the API side, this one script produced three `get_custom_budget` Tool Use blocks in a single assistant message, and that message ended with the stop reason `tool_use`.